**I granted computer use to a role in Claude Enterprise and thought that was all it took. Is anything else needed?**

Yes. Members also need Chat and Cowork unified, the capability for the new unified Claude experience, though it can come from that same role or from another one. Computer use is in beta and lets Claude use a user's computer through Claude Desktop. The organization-level setting is in Organization settings > Capabilities and is off by default, while the per-role grant is in Organization settings > Roles > Capabilities. The feature is rolling out to organizations gradually, so it may not have reached yours yet.